**The built-in Default workspace as a safe choice**

**Default** is the name of the workspace built into your Claude organization, and every service account is a member of it. You can therefore always select it as a Linked billing app's default workspace (Claude Platform, beta). Other workspaces qualify if they aren't archived and include the operator service account as a member. After saving an operator service account, open the **Client authentication** tab, find **Default workspace for platform auth mode OAuth tokens**, click **Choose workspace**, select one, and click **Save**.